**Opening, searching and inspecting output in a cloud session**

Someone working in a cloud session from Claude Desktop's Code tab can follow a file link in the transcript without leaving the app. The same person can look for a session file by searching in the Files pane and can read background command output in the Background tasks panel. All three abilities arrived on 2026-09-17 in v2.2553.0, as file viewing for cloud sessions.